# Decision guide: which November 12, 2026 addition answers an admin's question?

Claude Code 2.1.323, released on November 12, 2026, brought several additions that an organization's administrators deal with. Each has its own conditions.

**"What do our code reviews cost, repository by repository?"**
Use the Download CSV button that the release added to Code Review admin settings. The export lists review costs per repository. You choose the time unit (month, week or day) and the reach (one repository, one GitHub organization or all).

**"Can we list the Claude Tag sessions that people start in Slack?"**
On Enterprise plans, yes. The release added Claude Tag sessions started in Slack to the Compliance API, where you can list the sessions and read their transcripts. This coverage was added in beta.

**"Is Code Mode something we have to accept?"**
No. Code Mode is a way of working in which Claude writes JavaScript to call its tools. It was introduced as an experimental opt-in, which means it has to be turned on, and it can be turned off for an organization.

**"Can managed settings carry `CLAUDE_CODE_AUTO_MODE_MODEL` for Desktop users?"**
Support was added for Claude Desktop sessions on third-party providers. The setting takes effect once Claude Desktop includes version 2.1.323, and not before.

| Need | Where to go | Condition at release |
|---|---|---|
| Review costs | Code Review admin settings | Download CSV button |
| Slack session transcripts | Compliance API | Enterprise plans, beta |
| JavaScript tool calling | Code Mode | Experimental, opt-in |
| `CLAUDE_CODE_AUTO_MODE_MODEL` | Managed settings | Desktop on third-party providers, once it includes 2.1.323 |